Two slash commands in Claude Code, run in order, add Anthropic's skills marketplace and then install a plugin from it:

```text
/plugin marketplace add anthropics/skills
/plugin install claude-api@anthropic-agent-skills
```

Note that the marketplace is added as `anthropics/skills`, while the install command refers to `anthropic-agent-skills`. Asking Claude Code "Install the claude-api plugin from the anthropics/skills plugin marketplace" reaches the same result. What gets installed is the `claude-api` skill, which provides Claude API reference material.